Could a model reason well over complicated data from many sources, and could it run multi-step agentic workflows reliably enough that the team could trust them and explain them to enterprise customers? Those two questions mattered most in the model evaluation that Anthropic's case study attributes to Presien, the construction and mining safety company that went on to select Claude.